**We're baking an image for Claude Code that will never have network access to our plugin marketplace. I assume `CLAUDE_CODE_PLUGIN_KEEP_MARKETPLACE_ON_FAILURE` is the setting for that?**

Not for a fully offline deployment. Use `CLAUDE_CODE_PLUGIN_SEED_DIR` instead, and pre-populate the plugins directory when you build the image. The variable you named has a narrower job: it makes Claude Code skip a re-clone when the git host is unreachable, and only for a marketplace checkout that already contains `.claude-plugin/marketplace.json`. A marketplace that was never cloned still gets a clone attempt, so that approach depends on adding it once while online. Seeding at image build time is the approach meant for a deployment that stays offline.